A freelance web developer relies on several plugins and skills every day. A client gives her a cloud VM to work on, and she starts a checklist for reinstalling each add-on there by hand.

Much of that list is unnecessary with an SSH session in Claude Desktop, which runs Claude Code on the VM while she works from her laptop. Desktop copies most of her enabled user-scope plugins to the remote machine, along with most of the plugins and skills in her Claude account. Not every one comes along, and the session lists the plugins that Desktop omitted, so she checks that list.

One of her plugins has an API token pasted into a file. Desktop copies plugin and skill files as they are, so she removes the token before connecting, unless she trusts the VM with that secret.